Dr. Okafor runs a neuroscience group and has three recurring annoyances. He pastes the same project description into every new chat, he falls behind on the literature, and he cannot tell whether each newly released model is worth his attention.

In AI Fluency for Scientists (beta), a Claude Academy course for life scientists, learners build three things that match those complaints:

1. A workspace where Claude already knows their research, so they stop explaining it.
2. An agent that finds the new papers in their field and reports to them every week.
3. A five-task benchmark that shows whether a new model is better at their work.

Dr. Okafor would build these himself while working through the course, whose 40 lessons take about 3 hours and are mostly hands-on exercises in Claude.